**Do the financial services plugins run in Claude Code too? And can I send the output straight to an investment committee?**

Yes to the first question: Anthropic's open-source financial services plugins work across both Claude and Claude Code, so they aren't limited to one of the two products.

No to the second, at least not without a review in between. AI-generated financial analysis should always be reviewed by qualified professionals before it is used in decision-making. That holds for what these plugins produce, whether it's a DCF valuation model, a comparable company analysis, or a draft investment committee memo, and it holds in either product. Have a qualified person check the work first, and then take it to the committee.